# Worked example: one Claude Desktop setup for staging and production

An administrator manages a third-party (3P) deployment of Claude Desktop with a staging group and a production group. She has four requirements, and settings added in v2.110.0 (2026-09-15) meet each of them.

**Requirement 1: install the credential script once.** Both groups point `inferenceCredentialHelper` at the same script. Each group gets its own `inferenceCredentialHelperArgs`, a list of arguments that the app passes to the script in order, so the script can tell the environments apart. A group with the key unset would run the script with no arguments.

**Requirement 2: give new work a consistent start.** She sets `defaultModelEffort` to choose the effort level at which the default model starts. She then turns on `alwaysStartWithDefaultModel`, so every new conversation or task begins on the default model. As a consequence, a person's model and effort changes are no longer saved as their default, and she tells users to expect this.

**Requirement 3: cap effort on one model.** The cap belongs on that model's entry in `inferenceModels`, as `maxEffort`. It hides the model's higher effort levels and holds Code sessions to the cap. Her note to developers mentions that the release switched the Code tab to the standard model picker, where effort is a separate control beside the model name.

**Requirement 4: set tool permissions for a plugin's MCP server.** The plugin provides the server, so she does not want to declare how to launch it. Her `managedMcpServers` entry uses `transport: "policy-only"`, which sets tool permissions only.